**Q: How does root-cause-capa find our plant's configuration at the start?**

The root-cause-capa skill in Claude for Manufacturing begins by locating the plant setup with a shared script. Claude is told to run it from the task's own folder and never to `cd` into the plugin:

```
python3 -I <this skill's folder>/../../shared/scripts/plant_setup.py find
```

Next, Claude does the `setup_page_first` step, then reads the profile at `profile_path` and any rate at `rates_path`, following `../../shared/replies.md`. Three timing settings come from the `## Plant context` block: the source clocks (how each system records time), the shift boundary, and the skew self-check. The skill tells Claude to read the clocks and the measured skew from that block rather than assuming them.